**Three filters and what each one cannot see**

An agent built on the browser toolset, in beta in Anthropic's Python and TypeScript SDKs, has three places to stop a browser from reaching the wrong host. Each has a blind spot.

| Filter | What it checks | What it misses |
|---|---|---|
| URL policy (`url_policy`, or `urlPolicy` in TypeScript) | The URL in a `navigate` call | Links Claude clicks, form submissions, redirects, images and scripts on allowed pages, and where a hostname resolves |
| Request hook in the driver | Requests the automation library passes to it | WebSocket handshakes, service-worker requests and redirect hops |
| Egress policy | Outbound network connections | Loopback inside the container, when the rules are enforced outside it |

The URL policy is a function the developer writes, and the SDK calls it before `navigate` runs. Everything in its last column can still reach a host that the policy would have refused, so egress rules are needed to block those hosts.

The request hook belongs to the driver, the code that operates the browser, and is available when the driver has request interception. The automation library calls it ahead of each request. It should call the same function as the policy, which keeps one copy of the rules. To narrow its gaps, block service workers and use a hook that does see handshakes and redirect hops.

An egress policy enforced by the container's network covers both the requests that interception cannot see and the name resolution that the policy cannot see. Placement matters. A Kubernetes NetworkPolicy or a cloud firewall acts outside the container and has no view of loopback within it. If those are the only rules, a page can reach whatever listens there. A DevTools port is one such listener, and it lists the open tabs along with the address that controls each.